**Where in a Claude API request does the token budget for an agent loop go? Python SDK.**

Put `task_budget` inside `output_config`, and pass the beta header `task-budgets-2026-03-13` through `betas`. A task budget is an advisory token allowance for the full agentic loop, and the feature is in beta. This Anthropic Python SDK example streams a request to `claude-opus-5-6` with a 64,000-token budget:

```python
client = anthropic.Anthropic()

with client.beta.messages.stream(
    model="claude-opus-5-6",
    max_tokens=128000,
    output_config={
        "effort": "high",
        "task_budget": {"type": "tokens", "total": 64000},
    },
    messages=[
        {"role": "user", "content": "Review the codebase and propose a refactor plan."}
    ],
    betas=["task-budgets-2026-03-13"],
) as stream:
    response = stream.get_final_message()

print(response.usage)
```

After streaming, `stream.get_final_message()` returns the completed response.